**`e.provides` in Claude Code's `plugin.register` event**

`e.provides` lists a plugin's parts by kind, such as `modules`. It is a field of `plugin.register`, the event a Claude Code mod receives when another mod (a plugin that runs code) is about to load, and it requires Claude Code v2.1.326 or later. Passing `next` a copy of the event with `provides.modules` emptied loads everything in the plugin except its hooks module. In JavaScript:

```javascript
return next({ ...e, provides: { ...e.provides, modules: [] } })
```